A tabletop-campaign assistant rewrites its early messages whenever the rules change. Requests then fail with a 400: `Invalid signature in thinking block ... bound to a different conversation`.

The Claude API raises this when edited history is replayed with thinking blocks, the reasoning Claude produced earlier. It applies on every account for Claude Opus 5.6, Claude Sonnet 5.6, Claude Fable 5.2 and Claude Mythos 5.2. It applies under preserved thinking for Claude Opus 5.5, Claude Sonnet 5.5, Claude Haiku 5.5, Claude Fable 5.1 and Claude Mythos 5.1.

The lasting fix is an append-only transcript, where nothing already sent is altered. Rule changes go in as mid-conversation `role: "system"` messages, and tool changes as tool-change messages. Single-turn notes use turn-scoped `clear_at` reminders that are never deleted. Length is managed with server-side context editing and summary-only compaction in place of edits.